**Questions and answers: distributional convergence and Anthropic's counter-prompts**

*What is distributional convergence?*
It is Anthropic's explanation, given in its November 12, 2025 article "Improving frontend design through Skills," for why AI-generated frontends look generic. Models predict tokens according to statistical patterns in training data. Safe designs that work everywhere and offend nobody dominate the web data, and Claude, given no direction, samples from that high-probability center.

*How does a prompt push against it on fonts?*
Anthropic's example `<use_interesting_fonts>` prompt forbids the defaults by name:

```
Never use: Inter, Roboto, Open Sans, Lato, default system fonts
```

*What does it offer in their place?*
Four groups of examples. JetBrains Mono, Fira Code and Space Grotesk serve a code aesthetic. Playfair Display and Crimson Pro are the editorial choices. The IBM Plex family and Source Sans 3 are listed as technical, and Bricolage Grotesque and Newsreader as distinctive.

*Does Anthropic tell the model about the tendency directly?*
Yes. Its general-purpose `<frontend_aesthetics>` prompt begins by stating that the model tends to converge toward generic, "on distribution" outputs, says that in frontend design this creates what users call the "AI slop" aesthetic, and asks for creative, distinctive frontends "that surprise and delight."

*How large is that prompt, and what does it cover?*
It runs to about 400 tokens, small enough to load without bloating the context even as a skill, which is a document of instructions Claude loads on demand. Anthropic says it dramatically improves frontend output in four areas: typography, color, motion and backgrounds.